**Checking usage before a long task**

A grant writer has a deadline on Friday and keeps a tally on a sticky note of every request she sends Claude, hoping to guess whether she has room for one more long research report.

The tally is unnecessary, because Claude shows usage directly. In the unified Claude experience, where chat and Claude Cowork share one conversation, she opens **Settings > Usage**, or goes to claude.ai/settings/usage. Counting requests is also a poor guide: everything she does counts toward her plan's usage limits, and longer tasks that search the web, run code, or create files generally consume more than a quick question.

The unified experience covers Pro, Max, and Ultra plans on web, desktop, and mobile, and Team and Enterprise plans where **Chat and Cowork unified** is on. The support article "Usage limit best practices" lists ways to use less.